**Questions from an operations team running Claude Managed Agents with async tools**

A Claude Managed Agents session has async tools only when it is created with `async_tools={"type": "enabled"}`. The agent in such a session can keep working while its tool calls run. These answers cover what the monitoring side sees. They don't apply to the Messages API's async tools, which are a different feature.

*Our event log has tool calls but no trace of the code that issued them. Is something missing?*

Nothing is missing. The agent writes scripts that call its tools, and Anthropic's servers execute them. The scripts never appear in an event. Each call that runs still produces the events it normally would.

*Can we treat the `session.status_idled` webhook as the signal that a call needs our answer?*

No. As long as any other work can proceed, the session's status remains `running`. A call can wait on your client without that webhook, or the `session.status_idle` stream event, ever arriving. Answer the call when its tool-use event shows up.

*Our integration is built on webhooks alone. What has to be added?*

Add one of two things: hold an event stream open, or list the events of sessions that are `running`. Either one reveals waiting calls that no idle webhook announces.

*A stream closed cleanly in the middle of a turn. Was the work finished?*

Not necessarily. Connections can drop, and the server can also close a stream without an error once several minutes pass with no event, as happens during a single long call. Keep reconnecting until the turn has ended, and after each reconnect read the session's history to pick up whatever arrived during the gap.